An allow rule isn't enough to skip the prompt when Claude is about to change an artifact with an audience beyond the user's organization. The same holds when Claude has no way to check who the audience is. Claude Code introduced this ask-first behavior for artifact updates in its 2.1.323 release, as recorded in the changelog.